Faster startup on repeat use is something Claude Managed Agents (beta) provides for GitHub work. Consider an agent that handles one task per session, each time mounting `https://github.com/org/backend` through the session's `resources` list. Sessions after the first get going more quickly than they otherwise would. The reason is that Managed Agents caches GitHub repositories that sessions mount.